Wrap and unwrap are the operations that Anthropic requests from your key management service (KMS) under customer-managed encryption keys (CMEK). Wrapping encrypts a data key with your key, and unwrapping reverses that; data keys in turn encrypt your stored data. Every such operation is a round trip to the KMS. As a result, reading and writing stored data can take slightly longer.